**I resumed the agent, came back later, and it's paused. Nobody on my team did it.**

*Self-hosted Claude Managed Agents with risk detection. Is this a bug?*

Check whether automatic pause is turned on, because that would explain it. With automatic pause enabled in risk detection, the next check can pause an agent again even though an administrator resumed it. Clicking **Resume agent** is no guarantee that the agent stays active.

Any pause stops the agent's running sessions, blocks new ones, and ends the sandboxes of all its sessions, which resuming doesn't bring back. The intended order is to apply the fix and update existing sessions first, and resume after that.